Sometimes the tool an agent depends on belongs to someone else, and the developer cannot change it directly. If such a third-party API returns large results, context usage becomes the concern. The Claude API offers a way to lower it without touching the API: Claude writes code that calls the tool, and the code is invoked in the Code Execution environment. This option for unmodifiable third-party APIs and tools is Programmatic Tool Calling, known as PTC.